**The `wait` browser action**

`wait` pauses for a given duration. In the Claude Messages API browser toolset its input is `BrowserWaitInput`, which has a numeric `duration` field counted in seconds. The smallest accepted value is 0 and the largest is 30. The call is carried by a `BrowserWaitToolUseBlock` with `name: "wait"`. A five-second pause is written as:

```json
{ "duration": 5 }
```